**Version ranges with no common match in Claude Code plugins**

Several version ranges can pin the same Claude Code plugin or dependency, and sometimes no single version fits them all. You have three ways out: remove one of the plugins in conflict, update one of them, or request a wider constraint from the upstream author. Claude Code prints the clashing ranges in the error `<Plugin or Dependency> "<name>" has conflicting version requirements`.